**Zero data retention with Claude Code on Amazon Bedrock**

Zero data retention for Claude Code on Amazon Bedrock takes two actions, and an organization must do both. First, stay on Claude Opus 5.5 until the AWS or Anthropic account team confirms the account, and ask that team to also confirm that zero data retention is in effect for Opus 5.5 and any other model the sessions use. Second, pin Opus 5.5 for users. The steps exist because Claude Opus 5.6, the default Opus model where the region offers it, retains prompts and responses in unconfirmed accounts.